An existing Anthropic commitment can go toward the Claude usage in Cosmos by Harness, and paying as you go is the other option. Not every credit qualifies, since the Claude Marketplace listing warns that some credits can't be used. If Cosmos by Harness charges a subscription, that charge is billed separately from the Claude usage. These are the payment terms of linked billing, a beta feature available when Anthropic bills the customer's Claude Platform organization directly.